A generic IP posture, according to the README of Anthropic's claude-for-legal IP Counsel Plugin, is worse than having no posture at all. For that reason the plugin offers no default behavior to fall back on when a user's practice profile is unfinished. Each skill checks the profile before doing anything else, and on finding placeholder text it halts and directs the user to `/ip-legal:cold-start-interview`, the first-run interview that fills the profile in.